**Two values settle a waiting call**

Deciding on a paused tool call in Claude Managed Agents, which is in beta, requires saying which call you mean and what you decided. The call is identified by its tool-use event's ID, placed in `tool_use_id` (Java: `toolUseId`; PHP: `toolUseID`; C# and Go: `ToolUseID`). The decision goes in `result` as either `"allow"` or `"deny"`. Only events whose `evaluated_permission` equals `ask` accept a decision, and the API answers with a 400 error for the rest. The event that carries both values is `user.tool_confirmation`.